**When a chat test says nothing about scan limits**

A skill served over MCP can load in a Claude chat without having been held to the limits that Anthropic sets for scanned skills: all files returned in less than 55 seconds, no archives, compiled or minified code or system files, and paths within 400 bytes and 10 segments. Developers should verify these themselves. The gap appears when the server is added as a custom connector, unless the developer's Enterprise organization has turned on security scanning.